**Q: I'm on Claude Pro and keep hitting my limit in the middle of long work sessions. Is there any way to keep going without waiting?**

Yes, turn on usage credits. They are available to individuals who subscribe to a paid Claude plan, meaning Pro, Max, or Ultra. Normally, reaching one of your plan's included usage limits blocks you until that limit resets. With usage credits enabled and purchased, Claude switches you to pay-as-you-go pricing instead, so you pay for what you consume at standard API rates and your work carries on without interruption. The charges come on top of your subscription. You enable the feature in your Claude account under Settings > Usage.